**Where does the eager streaming flag go when tools are decorated functions?**

*In hand-written tool dicts I set `"eager_input_streaming": True`. I'm moving to the Python tool runner for the Claude API, and there's no dict anymore. What's the equivalent?*

It becomes an argument to the decorator. Declare each tool for the streaming runner (`client.beta.messages.tool_runner(...)` with `stream=True`, in the SDK's beta namespace) with `@beta_tool(eager_input_streaming=True)`, and its input streams as it is generated.

```python
@beta_tool(eager_input_streaming=True)
def save_note(title: str, body: str) -> str:
    """Save a note."""
    ...
```

Eager input streaming has a cost: the server no longer validates the tool input. The runner will not call your function on input it cannot parse. A `ValueError` surfaces while you iterate the turn's stream, so wrap the loop over the runner in a guard.